Concern 2 in the example spec.md of Claude Academy's AI-native SDLC playbook shows Claude flagging a clash between two of an insurer's skills, which are policies Claude applies while writing the spec. It reads:

```markdown
2. The portal-ux skill says every status shows a date. The brand-voice skill says
   never to state a payment date as a commitment. I cannot satisfy both as written.
   Proposed label: "Estimated date". Owner: compliance.
```

The entry states the conflict, offers a label as a proposal and assigns the matter to compliance.